**`this computer's history stays with an organization's sign-in`**

This Claude Code message is caused by the policy of a Claude Enterprise organization. Clearing it takes two steps, done in order. First, unset any other credential or cloud provider setting, along with any gateway setting. Second, sign in to the Claude Enterprise organization whose policy caused the message. The sign-in has to be to that specific organization.